# Troubleshooting: creating RBAC Groups in Claude Enterprise

These entries cover `POST /v1/organizations/rbac_groups`, the Claude API endpoint that adds an RBAC (role-based access control) Group to a Claude Enterprise tenant.

**The organization is not on Claude Enterprise.** The RBAC Groups API is offered to Claude Enterprise organizations and to no others. Check the plan before investigating the request itself.

**The call returns HTTP 403.** Look in the response body at `error.details.error_code`. The endpoint has one error code of its own, `sandbox_egress_restricted`, and it arrives with status 403. Any of the Claude API's general HTTP errors can come back as well, so read the code rather than assuming it from the status.

**Two groups share the same name.** This is allowed. Group names are not uniqueness-enforced, so the API does not refuse a second group called "Engineering" on the grounds that one already exists. Tell such groups apart by their `id` values.

**`role_ids` came back as `null`.** The `role_ids` field of the returned `RBACGroup` object is either an array of strings or `null`. An empty array means that no roles are attached. A `null` means something else: the role data could not be obtained at that moment. A retry is what separates the two cases, so do not record the group as having no roles on the strength of a `null`. Bear in mind that sending the create request again is a new create request, and the repeated name will not cause it to be rejected as a duplicate.